Moving to a newer model while lowering effort, the Claude Platform's per-request setting that exchanges cost for intelligence, can improve both score and spend. Anthropic saw this on 478 problems of its SWE-bench Pro coding subset. The baseline was Claude Opus 4.8 at its shipped default. A newer model scored higher than that baseline while spending about 30% as much per solved task under customer billing. That configuration was Claude Opus 5 with effort set to `low`.